Dispatch affects some Claude Cowork scheduled tasks, which are tasks Claude runs automatically at a chosen cadence. If you created a scheduled task in Dispatch and it is still on your computer, it stops running when Dispatch turns off for your account. A task that has already moved to the cloud keeps running. For that reason, check your scheduled tasks before you set one up again.